**Finding the specific error code of a failed file deletion in the Claude API**

To distinguish `cmek_key_disabled` from `organization_on_hold` after a failed call to the Claude API's Delete File endpoint (`DELETE /v1/files/{file_id}`), a client has to look in the response body, because both arrive with the same HTTP status, 400. The code is found by opening the body's `error` value, then its `details`, then `error_code`. Written as one path, the location of these codes is `error.details.error_code`.